Microsoft Teams is handled differently from Slack and Gmail in the Claude Cowork message sweep, a workflow that rounds up unread messages by topic and drafts replies. Claude is able to save its reply drafts in Slack and in Gmail. It cannot save drafts in Teams, so a reply that Claude writes for a Teams message stays in the chat.